Streaming from the Claude API while also reading the HTTP headers is possible in the Anthropic C# SDK. Call `CreateStreaming` through `WithRawResponse` to get the raw response, then loop over the deserialized items with `await foreach`. The `IAsyncEnumerable` for that loop comes from `Enumerate()`, the streaming counterpart of the `Deserialize()` method used on non-streaming raw responses.

```csharp
using System;

// client: AnthropicClient, parameters: the message request
var raw = await client.WithRawResponse.Messages.CreateStreaming(parameters);
var headers = raw.Headers;
await foreach (var streamed in raw.Enumerate())
{
    Console.WriteLine(streamed);
}
```